The volunteer coordinator of a community garden has a folder of newsletter articles, photos and planting guides that the board has already signed off. He wants to spread them over the coming weeks on Bluesky in an even mix, without writing new material.

For that plan he can turn to `bluesky-content-repurpose-calendar`, a skill in the Bluesky Posts Skills plugin by Automations.app, available in the Claude marketplace. It plans a balanced Bluesky editorial calendar, meaning a plan of what to post and when, and it builds that plan from existing approved assets. The garden's signed-off folder fits this condition. The skill stops at planning: it does no scheduling and no publishing. Once the calendar is ready, the coordinator still has to queue or post each item on Bluesky by his own means.